**Pairing session: a first web search request in the Claude Python SDK**

Two developers were adding live weather answers to a command-line tool. The senior one typed this:

```python
import anthropic

client = anthropic.Anthropic()

with client.messages.stream(
    model="claude-opus-5-6",
    max_tokens=1024,
    tools=[{"type": "web_search_20250305", "name": "web_search", "max_uses": 5}],
    messages=[
        {"role": "user", "content": "What is the weather like in New York City today?"}
    ],
) as stream:
    for text in stream.text_stream:
        print(text, end="", flush=True)
```

"You left out the schema," her colleague said. "Anthropic's `get_weather` example has a `description` and an `input_schema`."

"That one is a custom tool. Anthropic's web search example declares three keys: the type `web_search_20250305`, the name `web_search` and `max_uses` set to 5. Neither of the fields you mentioned appears."

He asked where the second request went, the one that sends results back.

"The documented stream for this prompt has everything in one request. Content blocks are numbered by `index`. Claude's opening text is 0, the search call is 1, the results are 2, and the answer starts at 3. The last block to close is 17. After it comes `message_delta` with `stop_reason` `"end_turn"`, and `message_stop` finishes the stream."

"What would I find at index 2?"

"A `web_search_tool_result` block containing an array of results. Every entry has the type `web_search_result` plus `title`, `url`, `encrypted_content` and `page_age`. In the example, the first `url` is `https://world-weather.info/forecast/usa/new_york/may-2025/`, `encrypted_content` is an encoded string, and `page_age` is `null`."

He noted that a display of page ages would need to handle a null, and they kept the `text_stream` loop for printing the answer as it arrived.